**Does `ant apply` still leave out vaults?**

*I tried `ant apply` the week it shipped and vaults weren't covered. I assume I still have to handle them separately?*

That was true of the first release, but it changed quickly. `ant apply`, the Anthropic CLI command that manages resources as code, gained the ability to manage vaults in version 1.34.0 (2026-09-18). Version 1.41.0 (2026-10-14) then made it resolve file paths in a deployment's `vault_ids`. You need 1.34.0 or later for vaults themselves, and 1.41.0 or later for file paths in `vault_ids`.

Amazon Bedrock is an exception. With `--bedrock-region` in use (added in 2.15.0, 2026-12-01), `ant apply` stops at a vault or a deployment, because Amazon Bedrock doesn't have them.